Meta-prompting at Hebbia means creating prompts that generate other prompts. The technique lets Hebbia, an AI platform for knowledge work, automatically produce optimal prompts for different types of analysis tasks. Product Manager Divya Mehta named the model behind it in Anthropic's case study of the company: "All of our meta-prompting in Hebbia is done using Sonnet." Her statement refers to Claude Sonnet and gives no version number.